`Channel member edits` is an Advanced setting in Claude Tag (Claude working in Slack channels) that decides whether channel members can edit a channel's settings from the `Configure` link in Slack. Set to `Block` on a workspace's page or on the Slack page, the organization-wide root, it makes the whole `Configure` page read-only for members of every channel beneath it. Claude Tag also declines Slack requests to change `How Claude participates`. The exception is a channel manager, an Enterprise role delegated by an Owner or a Claude Tag admin, who can still edit the instructions, the default model, and `How Claude participates`.